A tag displayed as "Cost code" in claude.ai appears as `cost_code` in a report request. To make the conversion, open the tags page under Organization settings, take the name, lowercase it, and swap every space for an underscore. The result is the tag key, the identifier that Claude Enterprise organizations use when grouping by project tag in beta reports from the Usage and Cost Analytics API.